**The Grep and Glob tools in the Claude Agent SDK for TypeScript**

Grep and Glob, the dedicated search tools, stopped being always registered in version 0.3.162 of the Claude Agent SDK for TypeScript. On native builds, sessions began defaulting to fast embedded `find`/`grep` search in Bash, matching the interactive CLI. Naming the tools in the `tools` option, or referencing them in `allowedTools`, keeps them, which is useful for intercepting searches through `canUseTool` or hooks.

```ts
allowedTools: ['Grep', 'Glob']
```